Before an admin script touches members or workspaces, it can read the organization's own record. The Claude Admin API serves that record from a path ending in `me`. With curl, every request needs an `anthropic-version` header along with a credential such as an Admin API key (`sk-ant-admin...`):

```bash
curl https://api.anthropic.com/v1/organizations/me \
  -H "x-api-key: $ANTHROPIC_API_KEY" \
  -H "anthropic-version: 2026-10-21"
```

Python code gets the result of `GET /v1/organizations/me` from `client.beta.organization.retrieve()`, and shell users run `ant beta:organization retrieve`.